**Prompting Claude to write a Zoom plugin skill**

"write about RTMS" is the kind of request to avoid, while "Create a use case for RTMS audio streaming to S3" shows the level of detail to aim for. Besides a specific request, the contributor should hand Claude relevant existing skills as examples, review each draft and ask for improvements, and always compare AI-generated content with official sources. These four practices (be specific, provide context, iterate, verify) are the Claude-specific tips in the contribution guide of the partner-built Zoom plugin in anthropics/knowledge-work-plugins.